Show notes for a community radio station come from a short Python job, and its maintainer is moving the Claude bill onto AWS Marketplace. He remembers that model names on AWS carry a vendor label in front, and he starts editing the model string to match.

That memory comes from Amazon Bedrock, the partner-operated service whose model IDs begin with `anthropic.`. His job uses Claude Platform on AWS, a separate offering that Anthropic operates through AWS infrastructure. There the model ID is the bare first-party string, such as `claude-opus-5-6`, and an `anthropic.` prefix must not be added. With `AWS_REGION` and `ANTHROPIC_AWS_WORKSPACE_ID` set in the environment, the call looks like this:

```python
from anthropic import AnthropicAWS

client = AnthropicAWS()
client.messages.create(
    model="claude-opus-5-6",
    max_tokens=1024,
    messages=[{"role": "user", "content": "Write show notes for tonight's jazz hour."}],
)
```